If Claude's virtual machine stops, restarts, misses the time limit for answering or returns an answer that Claude Desktop won't accept, the app can't tell how the EDR (endpoint detection and response) sensor install ended, or even whether the script ran. Two attributes on the failed event help: the final state seen before a run was cut off is `edr_last_observed`, and the check that a `malformed_status` answer failed is `edr_malformed_check`. Along with `malformed_status`, the common reasons are `vm_stopped` and `deadline_exceeded`, and the `edr_outcome_kind` is `unknown`.